The grader for a Claude Managed Agents outcome (beta), which scores an agent's artifact against a rubric, returns an explanation. That explanation either summarizes which rubric criteria passed and which failed, or confirms that the artifact satisfies the rubric. The feedback goes back to the agent, which has it available for the next iteration of its work.